**Q: We've never written down a brand voice. What tone will the emails come out in if I use the Marketing plugin's sequence skill?**

That depends on your local settings. The email-sequence skill in the Marketing plugin, part of Anthropic's knowledge-work-plugins repository, tells Claude to apply a brand voice automatically when one is configured there, and to let you know that it is doing so.

With nothing configured, as in your case, the skill has Claude ask this question: "Do you have brand voice guidelines I should follow? If not, I'll use a clear, conversational professional tone." You can supply guidelines at that point. If you have none to give, the fallback is that clear, conversational professional tone.